Marta grooms dogs out of a converted van and has no website. She cannot write code, has no eye for layout, and dreads writing the text that would go on each page. She wants one thing that handles all three jobs.

The Claude marketplace on claude.com lists a plugin called Website Generator by B12. According to its listing, it builds a website or web app in minutes, and it covers each of the jobs Marta is worried about: it generates the site, designs it, writes code and creates copy, meaning the written text of the pages. The plugin is powered by B12. Marta can select "Add to Claude" on the listing, and if she has a question for B12, the contact address given is hello@b12.io.